**Q: For a browser file upload in the Claude Messages API, I assume I can aim at the upload box by x/y coordinates. Right?**

No. The target of the `file_upload` action must be an element reference, such as `"ref_7"` returned by an earlier `read_page` or `find` result. The call appears as a `BrowserFileUploadToolUseBlock` with `name: "file_upload"`, and its input is a `BrowserFileUploadInput`, which sets the value of a file-input element to one or more files.

At least one of two fields is also required. `paths` lists file paths on the browser executor's filesystem. `document_ids` lists references to files the harness has staged, for deployments where the browser executor cannot read the caller's filesystem. An input with neither field does not meet the requirement.